Amara wrote a contract-formatting skill for her colleagues at a consultancy. A month later she is curious whether people reach for it in the chat app, in the coding tool, or in Cowork, since that will decide what she improves next.

The Claude organization Analytics API tracks this per skill and per day. `AnalyticsSkillActivity` holds per-skill activity data for a given day. Product-specific objects give activity metrics for a single skill on a given day:

- `AnalyticsSkillChatMetrics` covers Claude.ai.
- `AnalyticsSkillClaudeCodeMetrics` covers Claude Code.
- `AnalyticsSkillCoworkMetrics` covers Cowork.

In the first name, "Chat" refers to Claude.ai activity. Amara compares the three objects for her skill on the same date to see where it was used, then repeats the comparison over other days.